**How third-party developers extend Claude**

When a third-party developer wants to create an extension for Claude, the building blocks are MCP connectors and Agent Skills. The developer can package connectors, skills, or the two together. The resulting package is called a plugin, and Anthropic described it on September 25, 2026 as the main route for third-party extensions to Claude.